Compaction and context editing each have a beta flag of their own on the Claude API, and a C# request should carry the one that matches its edit class. When the Anthropic C# SDK request holds a `BetaClearToolUses20250919Edit`, the feature is context editing and the flag is `context-management-2025-06-27`. The other flag, `compact-2026-01-12`, is not for that edit, because it belongs to `BetaCompact20260112Edit`.

```csharp
ContextManagement = new BetaContextManagementConfig
{
    Edits = [new BetaClearToolUses20250919Edit()],
},
Betas = ["context-management-2025-06-27"],
```